Thirty-two delivery depots, each with its own cost label on a Claude project, feed a bakery wholesaler's regional report. The developer passes all 32 labels in one call and gets a `400` back.

The call goes to the Usage and Cost Analytics API, whose filtering by project tag is in beta under the header `analytics-usage-cost-2026-08-24`. A single request may filter by at most 20 tag values in total, and anything beyond that is rejected with `400`. The fix is to send fewer values per request, for example two requests of 16 depots each.

A separate `400` can appear when a request breaks one of the limits on grouping by project or project tag. In that case the error message names the limit that was broken, so the developer should read it and change the request to fit.